**Glossary: identifiers that come up when sizing Claude API spend**

**`count_tokens`**: The Claude API feature for measuring a prompt or file. It hands back the token count and runs no inference, which suits it to cost estimation.

**`token_type`**: A grouping dimension on the Usage and Cost Analytics API's `GET /v1/organizations/analytics/cost`. Every value it takes is also the name of a field in the response from `GET /v1/organizations/analytics/usage`, so grouping by it pairs each amount of money with the token count behind it.

**`model`, `service_tier`**: The two dimensions by which both analytics reads are grouped whenever realized rates (cost divided by tokens over the same range) are being derived.

**`context_window`, `speed`, `inference_geo`**: Conditional dimensions. Each joins the grouping on both `/cost` and `/usage` in cases where prices vary along it.

**`priority`**: A service tier whose rows report zero token cost in the analytics data. Filter them out of any rate calculation.

**Preserved thinking check**: A check that some Claude models run, and that becomes relevant once a cost-cutting change touches conversation history, the `system` prompt or `tools`, or swaps one model for another. Which models apply it, and the consequence of failing it on each, are listed on Anthropic's Preserved thinking page. Read that page before proposing such a change; it also governs which history edits are valid.